After a latency lever has had its one measurement against the current Claude API setup, the outcome is written down in a fixed, short form: a label and a reason that fits on one line. A measured latency search, which weighs many changes on the project's eval, allows three labels for such a change. It did its job on this workload, the result is inside the noise, or it failed. These are the statuses "kept", "can't tell" and "dropped".